**Can I edit an organization invite after creating it?**

*I made an invite with the Anthropic Python SDK and want to change it. What's the update call?*

The SDK's method reference shows no update method for invites. `client.organization.invites` offers four operations. `create(**params)` (POST /v1/organizations/invites) and `retrieve(invite_id)` (GET /v1/organizations/invites/{invite_id}) each return an `OrganizationInvite`. `list(**params)` (GET /v1/organizations/invites) returns `SyncPage[OrganizationInvite]`. `delete(invite_id)` (DELETE /v1/organizations/invites/{invite_id}) returns `InviteDeleteResponse`.

```python
invites = client.organization.invites
invite = invites.create(**params)
invite = invites.retrieve(invite_id)
page = invites.list(**params)
result = invites.delete(invite_id)
```